The person who manages Claude for a county office has been asked to let caseworkers search their mail and calendars through Claude. She administers the Claude organization but holds no administrator role on the Microsoft side.

The Microsoft 365 connector for Claude Desktop in Claude for Government depends on an application registered in Microsoft Entra. Registering it and approving its Microsoft Graph permissions for the whole tenant takes someone with one of three roles in the Entra tenant: **Cloud Application Administrator**, **Application Administrator**, or **Global Administrator**.

Her job is to find that person and send two things: the registration steps, and the permissions she plans to select under **Access** on the Config page. Once that administrator returns the **Application (client) ID** and **Directory (tenant) ID** and says which Microsoft cloud the tenant is in, she can fill in the Config page form herself.